**Skills as a record of team knowledge**

Much of what a team knows is held by individuals. In "Extending Claude's capabilities with skills and MCP servers," dated December 19, 2025, Anthropic describes skills as a way to capture this knowledge, which would otherwise stay in one person's head or be explained again whenever someone new joins. A skill is procedural knowledge for Claude, and it holds instructions, scripts, templates and assets. Its counterpart, a Model Context Protocol (MCP) server, connects Claude to third-party tools and holds a different set of things: tools, resources and prompts.

Anthropic names four kinds of work that skills suit best. The first is the multi-step workflow that involves tools. Meeting prep is the illustration, since it pulls from multiple sources before creating structured documents. The second is any process in which consistency matters, such as a quarterly financial analysis that has to follow the same methodology each time or a compliance review with mandatory checkpoints.

The third kind is domain expertise that a team wants to capture and share. Research methodologies, code review standards and writing guidelines are the examples given. The fourth concerns staff turnover: some workflows should survive when team members leave, and a skill preserves them by encoding institutional knowledge in reusable instructions.

Each of the four categories concerns how work is done. Reaching the systems where the data sits is the role that Anthropic assigns to MCP.